**How far back should hand removal of thinking go?**

It depends on the shape of the conversation. After a preserved-thinking 400 from the Claude API, inspect the message list before deleting anything. Does it contain a `role: "system"` message, or two consecutive messages sharing one role, such as two `user` messages? If so, remove all `thinking` and `redacted_thinking` blocks from the history. If not, begin at the block identified in the error and remove it together with each `thinking` or `redacted_thinking` block after it. Never add the removed blocks back.